A teammate's script works on his laptop, where his own settings are already filled in, and a few of its helper files start straight with code. He wants to add it to anthropics/claude-code-playground, the GitHub repository where the Anthropic DevRel team shares Claude Code setups, skills and demos. The Pre-flight checklist in that repository's pull request template has an item that catches both gaps:

```
- [ ] Every code file carries the copyright and SPDX header; the entry runs from a clean checkout with placeholder config only
```

The header rule applies to every code file, so the helpers need the copyright and SPDX header as much as the main script does. The second half means that working on his own machine isn't the test. He swaps his personal settings for placeholder config, makes a clean checkout, and confirms that the entry runs from there.